The word "parallel" in parallel tool use describes how Claude requests tools, not how an application must run them. A Claude API response can hold several `tool_use` blocks (tool call requests), and the API prescribes no execution order for them. Concurrent execution, sequential execution in order of appearance, and any combination are all allowed. The computer use tool and the browser use tool are stricter: when several of their member tool calls arrive in one turn, those run sequentially in the order they appear.